**Q: What's in the chat-sdk folder of Anthropic's claude-quickstarts repo?**

`managed-agents/chat-sdk` in the anthropics/claude-quickstarts GitHub repository holds the Chat SDK × Claude Managed Agents quickstart, a research analyst that you talk to in a browser chat window. The work is split between two parts. Vercel's Chat SDK owns the chat surface, and Claude Managed Agents (agents that Anthropic runs for you, with server-side sessions) owns the research, using one persistent session per conversation. As the analyst works, its reply streams token by token while a live feed shows the tool calls it makes. Those calls don't vanish when the turn ends: each turn's tool calls stay in the transcript as a collapsible trace.